**How to fill in identity and completeness on a pulse day record**

The pulse day record is the per-site, per-day history that the `morning-plant-pulse` skill of the claude-for-manufacturing plugin (repository anthropics/claude-plugins-official) stores. These steps cover the fields that say which day the record describes and how much of that day was visible.

1. Determine `production_day` by applying the site's day-boundary rule from `## Plant context`. Do not use the calendar day on which the run happened. State the convention you applied in the required `day_boundary` string.
2. Build `record_key` as `<site>_<YYYY-MM-DD>`. It serves as the `ArtifactData` document key in `pulse_days`, and a re-run for the same day overwrites the record stored under it.
3. Write two timestamps, each with a zone. `run_timestamp` is when the record was computed. `data_as_of` is the newest source refresh that the figures rest on; set it to null only when no source could be read.
4. Set `data_complete` to true only when all three exports (planning, production output and downtime) each cover the whole production day.
5. List every missing, stale or partial input by name in `gaps`. The list may be empty only when `data_complete` is true.
6. Set `backfilled` to true when the first run's back-fill writes the record rather than the run for that day.

A complete, back-filled day for the Fairview site includes these fields:

```yaml
record_key: Fairview_2026-08-30
site: Fairview
production_day: 2026-08-30
day_boundary: "day starts 07:00; third shift (23:00) belongs to the day it started"
run_timestamp: 2026-08-31T04:12:00-04:00
data_as_of: 2026-08-31T03:55:00-04:00
data_complete: true
gaps: []
backfilled: true
```